UI state in the email-agent demo (anthropics/claude-agent-sdk-demos) is stored persistently, and the database that holds it is SQLite. This state is the structured data that actions and listeners update and that React components visualize. In the backend of the demo's UI State and Components System, the part that provides this SQLite storage is named DatabaseManager.